A webhook endpoint in Claude Managed Agents (beta) is made of three parts. Its URL has to use HTTPS on port 443, with a hostname that resolves publicly. Its event types are the `data.type` values it subscribes to, such as `session.status_idled`, and it receives no others. Its signing secret is 32 bytes, carries the prefix `whsec_`, and is generated when the endpoint is created. Because the secret is displayed a single time, store it securely: you need it to verify deliveries.